Four integrations sit on the whiteboard for a construction-site coordinator agent, and each one signs in differently. The team needs to know how to store each login.

Vault credentials in Claude Managed Agents (beta) come in four types, chosen by how the service authenticates:

- The foreman's chat tool is an MCP server that uses OAuth 2.0, which calls for `mcp_oauth`.
- The punch-list tracker is an MCP server accepting a fixed bearer token, so it gets `static_bearer`.
- The permits MCP server is OAuth-protected, and the agent should call it as itself instead of as a user. With `wag`, no token is stored.
- The weather command-line tool reads its key from an environment variable. `environment_variable` covers such CLIs, SDKs and direct API calls.

The fourth choice carries a limit: `environment_variable` credentials are not yet supported with self-hosted sandboxes.